# Working files and solution files in the Eval-Driven Agent Development repository

The Eval-Driven Agent Development workshop asks participants to do two things: build an eval for a slide-generating Claude Managed Agent, and iterate that agent against the eval. It lives in the `eval-driven-agent-development` folder of anthropics/cwc-workshops on GitHub, as material that is not maintained and takes no contributions. Its CLAUDE.md tells Claude to assume it is at the workshop unless told otherwise, and describes a layout in which each activity has a working location and a separate store of solutions.

On the agent side, the working location is `resources/`, which contains the agent and environment definitions. Every change to the agent is made there. The `solutions/` directory holds evolved agent definitions, and Claude is not to reference them without an explicit request. Even with one, a solution agent is not deployed directly. Its system prompt changes are copied into `resources/agent.yaml`, and iteration continues on that agent.

On the eval side, the working file is `src/graders.ts`, where the graders live and where new ones are added on request. Solution graders sit under `src/graders/...`, and Claude does not import them unless asked. CLAUDE.md expects that such a request may come at some point, so that everyone is on the same base. A third piece, the eval runner in `src/eval-runner.ts`, should not be modified during the workshop.

Grading also relies on a Docker image named `cwc-pptx-render`, which packages LibreOffice in a container. It is produced with `docker build -t cwc-pptx-render .`, a command that CLAUDE.md has Claude hand to a subagent as early as possible in setup so that the image is built in advance.